**Q: I'm thinking about turning on async tools for our Claude Managed Agents sessions. Will I lose budgets, webhooks, MCP or anything else we already use?**

No feature on the usual list drops out. In Claude Managed Agents (beta, header `managed-agents-2026-04-01`), async tools work with permission policies, session budgets, subagents and advisors, workflow runs, defined outcomes, MCP servers, self-hosted sandboxes, session webhooks, web fetch, scheduled deployments and OpenTelemetry spans.

Two of these need attention before you switch. If you run a self-hosted sandbox, update its worker first. If you rely on session webhooks, know that a call might get no webhook, so a handler that expects one webhook per call can miss some.